Whether new Claude projects are asked for a tag value, and whether a tag key is allowed or required on chats and sessions, are settings of the key (a cost code is a typical key). Changing them is logged under the same type as archiving the key, reactivating it, or toggling it between any value and list-only values. In the Claude API's `GET /v1/compliance/activities` results, that shared type is `claude_project_tag_key_updated`.